**Helping people think for themselves**

If an AI makes a more convincing case for one side than the other, or will not engage with particular views at all, the person using it is being steered rather than helped to reason independently. The better role for AI is to support people as they explore ideas and reach their own conclusions. This is the principle Anthropic states when it explains why political bias matters in its work on Claude.